**Worked example: moving a Docker Compose deployment of self-hosted Claude Managed Agents from 0.15.0 to 0.20.0**

An operator has finished the release-specific preparation, let sessions finish, and stopped the sandboxes. The rest of the old stack is still up because the backup needs its database. The `age` public key, `cma-backup.agepub`, sits in the old Compose directory, and the new archive's `compose` directory is at `/opt/cma-0.20.0/compose`.

In the old Compose directory, the operator makes the encrypted backup. The only substitution is the old release number, 0.15.0. `$POSTGRES_USER` and `$POSTGRES_DB` stay exactly as typed.

```bash
set -o pipefail
docker compose exec -T postgres sh -c 'pg_dump -U "$POSTGRES_USER" -d "$POSTGRES_DB" -Fc' \
  | age -r "$(cat cma-backup.agepub)" -o cma_server-0.15.0.dump.age
```

Before running it, the operator confirmed that no file had that name, since `age` would have overwritten it. Had the command printed any error, the file would be unusable, and the operator would have fixed the cause and repeated the backup before going on.

Still in the old directory, the operator confirms that the new `.env` is in place and brings the old stack down:

```bash
ls "/opt/cma-0.20.0/compose/.env" && docker compose down
```

The `down` command carries no `-v`, because that option deletes the database. The last step builds and starts the new stack, and it waits until the server is healthy:

```bash
cd "/opt/cma-0.20.0/compose" && docker compose up --build -d
```

During that startup, the new release migrates the database first and starts the server afterward.